To administer a Claude Platform organization from the command line through the Admin API, a developer uses the `ant` CLI commands under `ant organization`. From code, the entry point depends on the SDK language. PHP reaches it as `$client->organization`, Java and Rust call the method `client.organization()`, and C# and Go capitalize it as `client.Organization`. The general form, which Python follows, is `client.organization`.